**Q: I maintain one component of the Model Context Protocol and spotted something worth improving in an area I'm not assigned to. Am I overstepping if I work on it?**

You aren't. Core Maintainers and Maintainers of the Model Context Protocol (MCP) are encouraged to improve any part of the MCP project, regardless of their formal maintenance assignments. Your assignment sets what you are responsible for, namely the documentation, issues and content suggestions in your own area, and you are welcome to contribute beyond it.

Pay attention to how you make the improvement. MCP Maintainers, Core Maintainers and Lead Maintainers should use the same contribution process as external contributors rather than changing repositories directly, which gives others insight into your intent and a chance to discuss it.